Kenji maintains a server that lets Claude query a museum's collection catalog. His director wants to know, once it is listed publicly, whether people use it and whether it is running well. Kenji has been thinking of tallying lines in his own logs each week.

Listing the server brings reporting with it. After a connector, such as a remote MCP server or MCP App, is published in Anthropic's Connectors Directory, its author gets server health and usage metrics for it.

These metrics come after publication, so submitting alone doesn't provide them. Kenji submits through the developer portal at claude.ai/directory/manage, waits for approval, and selects **Publish** on the connector's page. If **Publish** isn't visible to him, an organization Owner or anyone with the **Directory** permission can publish it.